`inline_agents` in the Claude Managed Agents workflows configuration is an optional field that decides whether a workflow run's plan, the program that the agent writes, can define inline agents. Such agents are defined by the plan itself and are not saved. The default is enabled. If the field is disabled, the `predefined_agents` array of saved agents must name at least one agent.

```
inline_agents: optional BetaManagedAgentsMultiagentInlineAgentsParams or null
```